An outcome in Claude Managed Agents, meaning a task graded against a rubric, runs alone: a session handles only one at a time. Outcomes can still be chained, by sending a new `user.define_outcome` after the terminal event of the previous one. While an outcome is in progress the session continues to accept `user.message` events for steering. Sending `user.interrupt` marks the current evaluation as `interrupted`.